**Q: We have a working agent loop with a few custom tools. Does adding Claude's browser tool call for a second, special loop?**

Keep the one you have. The sampling loop, which repeatedly calls the Messages API and returns tool results, is the standard agent loop with `{"type": "browser_toolset_20260801"}` added to `tools`. Only the tool-call step needs attention. A browser-only executor in Python filters blocks like this:

```python
if block.type != "tool_use" or block.toolset_name != "browser":
    continue
```

That filter is fine when the browser toolset is the only thing declared. With your custom tools in the request, it would skip their calls and leave them unanswered. Route `tool_use` blocks whose `toolset_name` isn't `"browser"` to their own handlers at that point.